**Q:** Code review on my connector for Claude's Usage and Cost API: a teammate flagged that it sends the HTTP library's default User-Agent. Does that matter to anyone?

**A:** It's worth changing. Anthropic asks developers who build an integration on this API to set their own User-Agent header, because it helps Anthropic understand usage patterns. The suggested form carries an app name, a version and a URL:

```text
User-Agent: YourApp/1.0.0 (https://yourapp.com)
```

Replace those three placeholders with your connector's details, and send the header along with `anthropic-version` and your Admin API credential. Keep in mind that the Usage and Cost API is the legacy option for Claude Console organizations; new integrations should use the Usage and Cost Analytics API, currently in beta.